**Questions and answers: when Claude Code's hipaa-default mod is present, and how it changes**

*What is it?* `hipaa-default` is a mod, a plugin built on a hooks module, that ships inside Claude Code for organizations under HIPAA. It refuses calls from mods and settings hooks that an administrator blocked or denied, unless the code is the organization's own.

*Must the session know about HIPAA at launch?* No. The mod is seated as soon as the session knows its organization is under HIPAA, whether that is at the start or at the moment the session finds out.

*What happens while the organization's answer is still pending?* If the machine holds a record of the same login under HIPAA, that record is treated as knowledge and the mod is seated.

*How long does a seat based on that record last?* It lasts until the answer for that login itself arrives without the HIPAA mark.

*Can a person switch the mod off with `/plugin disable`?* That command does not turn it off, and neither does any settings file other than managed settings. The off switch is the entry `"cc-plugin-hipaa-default@builtin": false`, placed under `enabledPlugins` in managed settings.

*What does a new rule require?* Three additions: a file in `hooks/rules/`, a hook with its `.catch` in `hooks/register.ts`, and a row in the rules table of the mod's README. The mod lives at `mods/hipaa-default` in the GitHub repository anthropics/claude-code.